MCP servers and vaults are the Claude Managed Agents primitives that the launch-your-agent skill selects for inputs that sit behind logins. Servers are listed in `mcp_servers[]`, and the vault setup is written into `LAUNCH.md`. A vault is created with `POST /v1/vaults` plus `/credentials`, after which `vault_ids` are supplied when a session or deployment is created. If people reach the agent through the founder's own product, the skill points to a vault-per-user pattern.